`is_enabled` is a read-only boolean on the `SpendLimit` object in the Claude platform's organization API. On an `organization` limit it is `false` when extra usage is switched off for that organization. In that state the limit's `amount` is kept, and it applies again once extra usage is switched back on. For every other kind of limit, `is_enabled` is always `true`.